**The self-serve HIPAA option is gone from the Claude org where we got EFS. Can a negotiated BAA through our account team get around that?**

It can't. To get Enterprise Frontier Safeguards (EFS) for an organization, your company confirms that the organization doesn't process protected health information (PHI), and Anthropic adds a record of that confirmation. While Anthropic has that record, the organization can't turn on HIPAA readiness by either path: neither the Claude Console with the standard Business Associate Agreement (BAA) nor a negotiated BAA.

The same confirmation explains what you're seeing, because the Claude Console hides the **HIPAA compliance** card for such an organization. Put workloads that process PHI in a separate organization.